`deniedModels`, the key that turns off single Claude models in Claude Desktop on third-party (3P) 20.10192.0 or later, must hold a list, even for a single entry:

```json
{
  "deniedModels": ["opus"]
}
```

A value of any other type has a wide effect. If the value isn't a list, every Claude model is off, and all of them stay off until the administrator corrects the value.